**`pagination.Page` or `pagination.PageCursor`: matching the type to the Go List method**

Code that declares a type for a list result in the Anthropic Go SDK (anthropic-sdk-go) has to choose between two pagination types. A `*pagination.PageCursor[...]` comes from listing skill versions, user profiles, external keys or federation issuers. Among these five List methods, one hands back a `*pagination.Page[...]` instead, holding `anthropic.APIKey` items, and that method is `client.Organization.APIKeys.List`.

| Method | First return value |
|---|---|
| `client.Skills.Versions.List` | `*pagination.PageCursor[anthropic.SkillVersion]` |
| `client.UserProfiles.List` | `*pagination.PageCursor[anthropic.UserProfile]` |
| `client.Organization.ExternalKeys.List` | `*pagination.PageCursor[anthropic.ExternalKey]` |
| `client.Organization.Federation.Issuers.List` | `*pagination.PageCursor[anthropic.FederationIssuer]` |
| `client.Organization.APIKeys.List` | `*pagination.Page[anthropic.APIKey]` |